**Q: So if I want a Zoom meeting to sit inside one part of my own page instead of taking over the whole thing, Component View is the one to pick?**

Yes. The Zoom Meeting SDK for Web has two views that differ in where they render, according to the comparison in the Zoom plugin's Component View skill. Component View renders an embeddable UI inside a custom container element that you choose and pass to `client.init()` as `zoomAppRoot`. Client View renders a full-page UI in an automatic `#zmmtg-root` container. The skill describes Component View as best for custom layouts and for React, Vue or Angular apps.

```javascript
const meetingSDKElement = document.getElementById('meetingSDKElement');

await client.init({
  zoomAppRoot: meetingSDKElement,
  language: 'en-US',
});
```